**Is renewing an expired MCP tunnel server certificate the same procedure on every machine? I assumed I'd run it everywhere. We're on Claude Enterprise.**

It isn't, and running it everywhere is wrong for some installs. Where the renewal happens depends on who issues the certificate:

- **The tunnel's setup component issues it:** renew in the cluster, or on the first host for Docker Compose.
- **You issue it yourself:** skip the setup component's renewal steps and renew your own server certificate.
- **An added Docker Compose host that copies its certificate from the first host:** never renew there. If the first host's certificate is also due, renew it on that host, then copy the new certificate to the added host.